**Claude apps gateway**

Claude apps gateway is Anthropic's self-hosted gateway. It comes with SSO (single sign-on) sign-in and OTLP telemetry. For Claude Code, it is one gateway choice, and the other is an LLM gateway product that an organization already runs. Anthropic doesn't endorse, maintain, or audit those third-party gateway products, and it doesn't support routing Claude Code to non-Claude models through any gateway.